Text that never came from the client can still sway whether a tool call goes ahead in a Claude Managed Agents multiagent session (beta), where a coordinator agent delegates to subagent threads. The server is able to read session content that falls outside the client's stated intent, and such content may tip a decision toward an allow as well as a deny. A developer should therefore not assume that only their own messages affect the outcome under the `auto` tool permission policy.